A systems integrator needs to send records into Zoom's quality product rather than only read from it, and asks which call puts something new in. In the Zoom Quality Management API, `POST /qm/interactions` adds an interaction. Its operation ID, the name that identifies the operation, is `Addinteraction`, with a lowercase "i".

```
POST https://api.zoom.us/v2/qm/interactions
```

The Quality Management reference in the Zoom plugin, part of Anthropic's knowledge-work-plugins repository, lists six operations, and this is the only one that is not a GET request. It shares its path with `GET /qm/interactions`, which lists interactions, so the method decides which operation runs. If the integrator also hoped to add evaluations, the reference shows no such call: all three Evaluations operations that it lists are GET requests.